**When your bucket can't be selected for a new workspace**

Suppose you set up an Amazon S3 or Google Cloud Storage bucket for Enterprise Frontier Safeguards (beta, Claude Platform), and the Claude Console won't let you pick it while you create a workspace. Buckets from either provider become usable by workspaces only after passing a check, so look at that result first. The check is called **Test setup**. If the bucket passed and the problem remains, or workspace creation never completes, the next step is your Anthropic account team.